**My code sends `claude-opus-4-8` to the Claude API. What explains how these model name strings work, and how versions get pinned?**

That string is the model ID of Claude Opus 4.8 on the Claude API, and the page that explains such IDs is titled "Model IDs and versioning." Its address is https://platform.claude.com/docs/en/about-claude/models/model-ids-and-versions, and it describes how model IDs, aliases and pinned snapshots work. The terms to look for there on your versioning question are "alias" and "pinned snapshot."

One related detail matters if you move between platforms: the ID is not the same everywhere. Claude Opus 4.8 is `anthropic.claude-opus-4-8` on Amazon Bedrock and `global.anthropic.claude-opus-4-8` on Amazon Bedrock (bedrock-runtime), while Microsoft Foundry uses `claude-opus-4-8`.